**Q: I never worked out a labor burden rate. I'm assuming the payroll-prep skill won't make one up for me when it costs my jobs. Correct?**

Correct. The Books Sync reference of the payroll-prep skill, in Anthropic's small-business plugin, says: "Do not invent a burden rate." A burden rate is the loading added on top of raw wages to reach fully burdened labor cost. The reference's example is a made-up 22% loading, which "makes every job margin wrong in the same invisible direction." Because the skew is the same across jobs, nothing stands out to warn you. When the owner has not provided a rate, the skill tells Claude to allocate raw wages to jobs and label them as raw wages.